**Rendering a nested transcript of subagent work**

If a foreground subagent's text and thinking seem to be missing from a TypeScript Agent SDK message stream, the cause is the default behavior: Claude Code leaves those blocks out. An application that wants to draw a nested transcript can have them delivered as assistant and user messages, each carrying a `parent_tool_use_id`. The setting that turns this on is `forwardSubagentText: true` in the `query()` options; it is off until you enable it.